**How to measure a Claude API prefix before and after adding tool search (Python SDK)**

The prefix is the system prompt and tool schemas sent with every request. In the code below, `MODEL` is your model string, `SYSTEM` is your system prompt, and `TOOLS` is your list of custom tool definitions.

**Step 1: count the baseline.** Pass the request's parts to `count_tokens` and read `.input_tokens`. Repeat the call after each trimming step to see what the step saved.

```python
import anthropic

client = anthropic.Anthropic()
messages = [{"role": "user", "content": "Claim CLM-001: dented bumper"}]

before = client.messages.count_tokens(
    model=MODEL, system=SYSTEM, tools=TOOLS, messages=messages
).input_tokens
```

**Step 2: defer the tools that most turns do not need.** With the tool search tool, any tool marked `defer_loading: True` is kept out of the prefix. Only the search tool and the tools you left un-deferred are rendered. Claude loads the others by name at the moment it needs them, and the prompt cache is preserved.

```python
tool_search = {"type": "tool_search_tool_regex_20251119", "name": "tool_search_tool_regex"}
always_on = {"get_claim", "approve_claim", "deny_claim", "route_to_supervisor", "refer_to_siu"}

deferred_tools = [tool_search] + [
    ({**t, "defer_loading": True} if t["name"] not in always_on else t) for t in TOOLS
]
```

Keep the `always_on` set small. Here it holds an insurance agent's claim lookup and its four final-decision tools.

**Step 3: measure again with a different method.** Tool search is a server tool, and `count_tokens` rejects server tools. Send a real request limited to one output token and read the billed input from its usage object.

```python
after = client.messages.create(
    model=MODEL, max_tokens=1, system=SYSTEM,
    tools=deferred_tools, messages=messages,
).usage.input_tokens

print(before - after, "tokens saved")
```